Turning streaming on for the second half of a Claude turn is allowed, and so is giving that half a larger `max_tokens`. The follow-up request can likewise alter `service_tier`, `server_timeout_minutes`, `thread` and the authorization tokens inside `mcp_servers`. Edits to `cache_control` are accepted except at the top level of a thread continue request. All of these belong to the fields that a resuming request may change in the Resumable Messages beta.